# How Claude Code's WebFetch tool reads a page, and when it asks first

WebFetch is the built-in Claude Code tool for looking something up on a web page. You can supply the URL, or Claude can, perhaps from a WebSearch result. On most pages the full text never reaches Claude. Claude poses a question about the page, and a separate model call reads the page and sends back an answer.

## The permission mode decides the prompt

Terminal and VS Code sessions start in auto mode by default. In that mode a classifier reviews each fetch in your place and can block it, so no prompt appears unless an `ask` rule matches the domain. Manual mode and `acceptEdits` mode work differently: Claude Code asks your permission before fetching.

## Fetches that go through silently

A missing prompt for a domain you never allowed has a few possible causes. Claude Code ships with a built-in set of preapproved documentation domains and skips the prompt for them. It also skips the prompt in `auto` and `bypassPermissions` modes. An `ask` rule for the domain requires the prompt anyway. The preapproved set isn't inherited by sandboxed Bash commands.

## Approving a domain in advance

When a prompt offers it, you can select **Yes, and don't ask again for `<domain>`**. You can also write the allow rule into a settings file:

```json
{
  "permissions": {
    "allow": ["WebFetch(domain:example.com)"]
  }
}
```

Run `/permissions` in a session to see the rule listed, and select it to learn which settings it comes from.